**Q: With the headless checkout skill in the Xsolla AI Toolkit, I assume I'm stuck with a fixed payment screen that I can't change. True?**

No. The headless-checkout-integration skill in the Xsolla AI Toolkit plugin for Claude integrates Xsolla Headless Checkout, which the plugin's listing describes as a fully customizable, client-controlled payment UI. It is built on the `@xsolla/pay-station-sdk` JavaScript SDK. Although the interface is under the client's control, the listing states that card data stays isolated in secure iframes. The Headless Checkout SDK is also one of the three parts, with Login and the Store API, that make up an Xsolla Headless Shop.